Jonas builds software for property managers and gives one large customer its own area in his Claude organization. His code tries to check that every call made there names that customer's profile, but a new code path occasionally skips the check.

The Claude API can enforce it. The `user_profile_id` parameter of Create Workspace (`POST /v1/organizations/workspaces`, beta organization API) attaches a user profile to the Workspace. Every inference request through the Workspace must then name that profile, and the API rejects a request that names none or a different one.

```json
{"name": "Harbor Homes", "user_profile_id": "<user profile ID>"}
```

The attachment is permanent: the user profile can't be replaced or removed later. It also can't be deleted until every Workspace that has it is archived, so Jonas adds archiving to his customer offboarding steps.